At the end of November 2026, a high school biology teacher was planning the last weeks of term in several long conversations with Claude Sonnet 4.6. He had read that this model was leaving the menu and did not know what to choose in its place. Anthropic's claude.com changelog entry of November 24, 2026 gave a direct answer: "Switch your chats to Claude Sonnet 5.5 before then." The word "then" referred to December 8, 2026, the day Claude Sonnet 4.6 was to leave the model selector on Free, Pro, Max, and Ultra plans. The model selector is the control where a user picks the model for a conversation. To follow the advice, the teacher would open each Sonnet 4.6 chat and pick Claude Sonnet 5.5 before December 8, 2026.